**A read-only credential is hogging a host that I need in my Claude Tag Bundle. My plan: delete it over the API, then add mine. Will that work?**

The delete step will fail. The Claude Tag API (beta, for Claude Enterprise organizations) refuses both updates and deletions of a read-only credential with `credential_read_only`, status `400`:

```text
the credential is read-only; it is changed in claude.ai
```

The overlap itself shows up as `credential_host_in_use`, status `409`, when a read-only credential in the Bundle covers one of your `allowed_hosts`. You have two ways out. Leave that host out of your request, or go to claude.ai and remove the host from the read-only credential. `error.details.credential_id` tells you which credential it is.